**Questions and answers about vidIQ for Claude**

*What is vidIQ in the Claude marketplace?*
It is a connector that gives Claude research and content workflows for creators. The answers below draw on its marketplace listing.

*What can it do on Instagram and TikTok?*
On Instagram, it can discover public profiles and reels. On both Instagram and TikTok, it can search outlier content and creators.

*Where does the data for those two platforms come from?*
The listing states that it comes from a mix of third-party sources and vidIQ's own first-party collection.

*Does the Instagram data come from Meta's official API?*
No. The listing's wording is: "Instagram data is not sourced through Meta's official API."

*Which listed tools relate to videos?*
The video-related names include `vidiq_video_stats` and `vidiq_get_videos_by_ids`. Transcripts and comments each have a tool, `vidiq_video_transcript` and `vidiq_video_comments`. Two more are named for similarity, `vidiq_similar_videos` and `vidiq_similar_thumbnails`.

*Are there tools for earnings?*
Two appear in the list. One is `vidiq_video_earnings_estimate`, and the other is `vidiq_earnings_calculate`.

*Do any tool names refer to something other than content, channels or earnings?*
The list also contains `vidiq_balance` and `vidiq_submit_feedback`.